**"Channel actions" endpoint in Zoom Video Management**

"Channel actions" is a Zoom Video Management API endpoint in the Channels group, and it has no granular OAuth scope of its own. The scopes reference in the oauth skill of the partner-built Zoom plugin (anthropics/knowledge-work-plugins) gives it `video_mgmt:update:channel` and `video_mgmt:update:channel:admin`. Those are exactly the two scopes listed for the "Update channel" endpoint, so the two endpoints share one pair.